**Organization policy reaches app-provided Chrome tools**

An organization's Claude in Chrome policy now extends to tools that come from an app running Claude Code. For a user working in the Code tab of the Claude desktop app, for instance, the Claude in Chrome tools that the app supplies follow that policy. The release that introduced this is Claude Code 2.1.321.